The Company Overview in the S&P Global plugin's Sales/BD (business development) tear sheet is written without investor jargon. Its reference gives two substitutions as examples: say "sells" rather than "monetizes", and say "yearly revenue" rather than "top-line CAGR". The standard behind these choices is stated directly: "A non-finance person should understand every sentence." The rule applies to the short prose description of the prospect that a sales rep reads before a meeting.